**`nonce`, `email`, `name`: claims tied to the authorization request**

`nonce`, `email`, and `name` appear in an ID token from signing in with Claude (Beta Service) only under certain conditions. `nonce` echoes the value that the app sent in the authorization request and is absent if none was sent. `email` requires the `email` scope. `name`, the full name on the person's Claude account, requires the `profile` scope and an account that has a name.